# Troubleshooting: missing or unexpected subagents in Claude Code

A custom subagent is a specialized assistant defined in a Markdown file, identified by the `name` field in its frontmatter.

**Claude can't find the subagent I just created.** Restart Claude Code, then request it by name again, for example "Use the code-improver agent to suggest improvements in this project". A successful delegation leaves a tool call row in the transcript that looks like `code-improver(Suggest code improvements)`.

**`/agents` shows no wizard.** The interactive wizard, with a Running tab for live subagents and a Library tab for creating, editing, and deleting them, belongs to Claude Code v2.1.197 and earlier. On later versions the command prints a reminder to ask Claude or to edit `.claude/agents/` and `~/.claude/agents/` directly.

**My personal definition is being ignored.** Another location probably uses the same name and outranks it. From highest to lowest, the order is managed settings (organization-wide), the `--agents` CLI flag (current session), `.claude/agents/` (current project), `~/.claude/agents/` (all your projects), and a plugin's `agents/` directory (wherever that plugin is enabled). A personal subagent is fourth of five, so three sources can override it.

**A different version loads depending on where I start.** Claude Code looks for project subagents by walking upward from the current working directory and reading each `.claude/agents/` until it reaches the repository root. Where several of those directories share a `name`, the definition nearest the working directory is used.

**I have two files, but only one subagent appears.** Check whether both declare the same `name` under one `.claude/agents/` directory, subfolders included, because Claude Code loads only one of such a pair. Run `/doctor`, the setup checkup, which reports same-directory files that share a name and proposes renaming or removing all but one.